Long turns call for a higher `timeout` in the Anthropic Ruby SDK even with auto-resume switched on, because hitting `timeout` ends a request without a resume. The default is 10 minutes, except for a stream that has already started. Both that limit and `max_tokens` are counted per request, so a turn made of several requests is not bounded by either as a whole. The beta class that chains those requests together is `BetaAutoResumeMiddleware`.